**The flow directory as the record of an eval hill-climb**

In the `/claude-api hillclimb` workflow, which improves a Claude-powered app by repeatedly changing it and rerunning a fixed eval, the flow directory (`.claude/hillclimb/<flow>/`) holds the evidence for choosing among variants, the versions of the app tried in each round. Every metric that informs the choice goes on the result rows, in the status table and in the report before the recommendation is made. The user should be able to verify each number from `report.html`, `narrative.md` and the `vN/` files, without the chat history.